Priyanka is preparing a budget review and wants Claude for Government usage for a specific stretch of weeks rather than the most recent month. She also wonders how far back she can look.

On the **Analytics** page of the tenant admin portal (in beta), a tenant administrator chooses the period with two fields, **First day** and **Last day**, and then clicks **Apply**. Those days are UTC days, so Priyanka should read them as UTC rather than as her office's local calendar days.

Two limits apply. The range has to sit within the last 365 days, with today counted as one of them, and it can't begin before July 1, 2026. A report on June 2026 is therefore out of reach on this page, while one beginning on July 1, 2026 works as long as that date is still inside the 365-day window.